"Why did this one get turned down?" is the question a support lead at a home-security installer keeps asking the developer of their Claude API help desk bot. The developer logs every declined request as a single "blocked" event, so the dashboard can't tell one kind of decline from another.

Claude Platform calls a declined request a refusal, and each refusal has a refusal category that takes one of several values. For each value, Anthropic documents three things: what it covers, which models return it, and how to handle it. The developer can record the category with each refusal, group the dashboard by it, and look up the documented handling for each value. Because the models that return each value are listed, the developer can also check which categories apply to the model the bot calls.